`partials/connectors/email-examples.md`, the email connector list in Anthropic's Claude for Financial Advisors plugin, names Gmail and Microsoft 365 and records only which systems exist, never which are connected. Its instruction to Claude is that whether one of them is connected in the current session "is settled only by looking for its tools." The file also tells Claude never to report a system as connected, or as not connected, because its name appears on the list.